Pro, Max, and Ultra were the first plans to receive the single Claude that combines chat with Claude Cowork, which had been Anthropic's separate place for bigger work. The release was gradual: Anthropic said on September 16, 2026 that it would arrive over the coming weeks. It covered new subscribers as well as existing ones, applied to the web, desktop, and mobile versions of the Claude app, and required no switch to be flipped by the user.